Reporters complain that their newsroom assistant, running on `claude-opus-5-6`, searches the photo archive when they ask for past articles. It connects to five remote servers with dozens of tools, and several are described only as "Search".

With many tools available through the MCP connector, the beta Messages API feature for remote Model Context Protocol servers, Claude selects by tool name and description. Clear, specific descriptions improve accuracy, so the first fix is on the servers: "Find published articles by keyword and date" separates one tool from its neighbors.

For a tool set this large, the developer should also consider pairing `defer_loading` with the Tool search tool, so that each query surfaces only relevant tools. The setting goes on a server's toolset:

```json
{
  "type": "mcp_toolset",
  "mcp_server_name": "photo-archive",
  "default_config": {"defer_loading": true}
}
```